Where the workspace goes on Google Cloud

Helen, a data engineer at a research lab, reaches Claude through Google Cloud (Anthropic managed). She needs one skill's details and is unsure where her project and workspace identifiers belong in the request.

For the beta Get Skill endpoint on Google Cloud (Anthropic managed), both go in the URL path, and a gcloud access token serves as the bearer token:

```bash
curl https://claude.googleapis.com/v1/projects/$ANTHROPIC_GOOGLE_CLOUD_PROJECT/locations/global/workspaces/$ANTHROPIC_GOOGLE_CLOUD_WORKSPACE_ID/invoke/v1/skills/$SKILL_ID \
    -H 'anthropic-version: 2026-10-21' \
    -H "Authorization: Bearer $(gcloud auth application-default print-access-token)"
```

The host is `claude.googleapis.com`. The project follows `projects/`, the location is `global`, and the workspace ID follows `workspaces/`. After `invoke` comes the usual `/v1/skills/$SKILL_ID`. The shell runs `gcloud auth application-default print-access-token` and inserts its output into the `Authorization` header, so Helen does not paste a token by hand.